An associate dean reviewing clinic workloads has an idea. If student drafts already pass through a software checkpoint, perhaps routine items could clear on their own and professors could drop weekly case meetings.

The supervisor-review-queue skill in Anthropic's Claude for Law School Clinics plugin (legal-clinic) rules out both. It lists auto-approval among the things it does not do: the professor approves. It also does not replace the clinic's existing supervision structure. The skill describes itself as "a gate for work product, not a substitute for case rounds, one-on-ones, or watching students in action." Its job is to hold student output until a professor approves it, edits and approves it, or returns it with a note. It does not even run unless the professor chose the "formal review queue" style, which is one of three supervision models.